**I've used plenty of scraping APIs. Inside the Oxylabs plugin for Claude, what does `oxylabs-web-api` actually do?**

It handles searching and reading. `oxylabs-web-api` is one of the components included in the Oxylabs Web API plugin, which Oxylabs makes for the Claude marketplace. The component searches the live web and reads any web page through the Oxylabs Web API, and it does so via that API's MCP tools; the plugin's connection goes to `mcp.oxylabs.io`. Search results are ranked for the target country, meaning the country the search is aimed at. When it reads a page, the full page comes back as clean Markdown, and that includes JavaScript-rendered pages.